**Q: Experienced dev, first Zoom App. What's the pattern for picking the right UI at startup for each surface?**

Call `config()` and switch on `config.runningContext`, the value that names the Zoom client surface where the app is loaded. The partner-built Zoom plugin in Anthropic's knowledge-work-plugins repository imports `zoomSdk` from `@zoom/appssdk` and maps contexts to four UIs. `inMeeting` and `inWebinar` get a meeting UI, `inMainClient` gets a dashboard UI, `inImmersive` and `inCamera` get a Layers UI, and any other context gets a fallback UI.

```javascript
import zoomSdk from '@zoom/appssdk';

async function init() {
  const config = await zoomSdk.config({
    capabilities: [
      'getMeetingContext', 'getUserContext', 'getRunningContext',
      'connect', 'postMessage', 'onConnect', 'onMessage',
      'shareApp', 'runRenderingContext'
    ],
    version: '0.16'
  });

  switch (config.runningContext) {
    case 'inMeeting':
    case 'inWebinar':
      initMeetingUI();
      break;
    case 'inMainClient':
      initDashboardUI();
      break;
    case 'inImmersive':
    case 'inCamera':
      initLayersUI();
      break;
    default:
      initFallbackUI();
  }
}
```